Once a sprint retro in Claude Cowork reflects your team's standards, you can keep those standards for future runs. There are two ways, and each takes a few minutes of conversation. You can ask Claude to turn what you've done in the task so far into a new skill, or you can ask it to "edit the /tech-debt skill with my feedback." This works because plugin skills, including the Engineering plugin's `/tech-debt`, are meant as starting points that you adapt.